**Briefing: what anthropics/claude-code-playground is**

The GitHub repository anthropics/claude-code-playground gathers Claude Code setups, skills and demos that the Anthropic DevRel team found useful or fun and wanted to share. That team maintains it. Its README states that it is not an official Anthropic product and calls it a playground.

**Contents.** The material falls into four groups:

1. The way the DevRel team actually sets up Claude Code: real hooks, `CLAUDE.md` files, `settings.json` examples and end-to-end personal workflows, with commentary on why.
2. Demos of what is possible.
3. Reusable skills that the team uses itself and that are not part of the official plugin marketplace.
4. Launch demos, meaning demos shown at model launches.

**How much weight to give it.** According to the README, nothing in the repository is best-practice canon. Readers are asked to treat it as "here is what we did", not "here is what you should do". A hook or settings file found there records one team's practice rather than a recommendation.

**Where the files come from.** The public repository is an export. Entries are first staged in a private source repository, which is the source of truth, and they reach the public side by hand. For every export a maintainer begins with a clean, up-to-date checkout of the private `main`, reviews the full diff of the export against a checkout of the public repository, and then commits and pushes the result personally.